**With sandboxing on, I can treat Claude Code as securely contained, correct? And do I maintain its paths separately from my permission rules?**

Don't rely on it that way, because Claude Code's sandboxing isn't a security boundary. What it does provide is OS-level enforcement that limits the filesystem and network access of shell commands. It covers commands from the Bash, PowerShell and Monitor tools, along with their child processes. Which tools Claude Code may use in the first place is controlled by permissions.

The two configurations are also connected. Claude Code takes paths and domains from your sandbox settings and from the permission rules in your settings, then merges them into the final sandbox configuration.